**`allowed_domains` set to `[]`, to `null`, or omitted**

`allowed_domains` cannot be an empty list on a `web_search` or `web_fetch` entry in Claude Managed Agents (beta header `managed-agents-2026-04-01`), and neither can `blocked_domains`. This Python entry fails:

```python
{"name": "web_search", "allowed_domains": []}
```

The response is a 400 `invalid_request_error` with a message such as `allowed_domains: Empty list of domains is ambiguous. Provide at least one domain or null.` Leaving the field out, or sending `null`, is how an entry applies no restriction.